# How to set up in-app AWS sign-in for Bedrock in Claude Desktop on 3P

Claude Desktop on 3P can sign users in to AWS from inside the app, so they don't need the AWS CLI. The feature uses AWS IAM Identity Center and four string keys, available since version 1.6259.0.

1. **Set the runtime region.** Put the AWS region of the Bedrock runtime endpoint in `inferenceBedrockRegion` (**AWS region**, since 1.2581.0).
2. **Turn on the sign-in.** Fill in `inferenceBedrockSsoStartUrl` (**AWS SSO start URL**). This key enables the in-app flow and is set together with the three keys in the next step.
3. **Add the companion keys.** `inferenceBedrockSsoRegion` is the IAM Identity Center home region, which is a separate key from the runtime region in step 1. `inferenceBedrockSsoAccountId` is the 12-digit AWS account ID assigned to users in IAM Identity Center. `inferenceBedrockSsoRoleName` is the permission set that lets users run Claude in that account.
4. **Choose a service tier, if you use one.** `inferenceBedrockServiceTier` (since 1.5186.0) takes `flex` or `priority`, and the app sends it in the `X-Amzn-Bedrock-Service-Tier` header. For on-demand, don't set it.
5. **Plan for user approval.** The start URL, SSO region, account ID and role name are consent-required keys, and so is `inferenceBedrockBaseUrl`. When a bootstrap server (a server that returns configuration to the app) supplies such a value, it takes effect only once the user approves it. The exception is a server whose address was set by machine-scoped device management, and `trustBootstrapDelivery` overrides the default. Values placed in an MDM profile, the local configuration file or the Enterprise Admin Console apply with no approval.